**How long a trial pregnancy is tracked, and what gets recorded**

A pregnancy reported during a clinical study can end in live birth, miscarriage, elective termination, ectopic pregnancy or stillbirth, and the protocol calls for tracking it through delivery to learn which. Complications and any birth defects go into the outcome report with the outcome itself, while infant health at birth is collected only with the participant's consent. These requirements are what Claude writes into protocol Section 8.3.9 under `04-protocol-operations.md`, the Step 4 subskill of the clinical-trial-protocol skill in Anthropic's anthropics/life-sciences GitHub repository.